Before a demand letter can be judged, its contents have to be broken into fields. Who sent it, who signed, and did outside counsel sign? Which company entity or person received it, how was it delivered, and how does the date received compare with the date signed? What type of demand is it, what does it ask for and by when, what facts and legal basis does it assert, what does it threaten, and is it framed as a settlement communication? Claude answers these in the first step of `/demand-received`, a skill in the claude-for-legal litigation-legal plugin.